**Q: What was site safety work like before Presien built /loop with Claude? I'm trying to understand the problem they set out to fix.**

A: It was manual and reactive, as Anthropic's case study on Presien tells it. Managers sifted through dashboards and video clips to assess risk, a process that didn't scale, while machines kept collecting thousands of data points for teams already buried in review. Reports were compiled by hand, and safety briefings were often generic. There was no way to gain insights across a project, cross-reference alerts against regulations, or catch compliance issues before they became incidents. /loop is the agentic intelligence platform Presien created with Claude to reason over live construction and mining worksite data.